An executive summary, a business overview, financial analysis, and market positioning are the parts of the full Confidential Information Memorandum (CIM) that Anthropic's Investment Banking Plugin drafts for a company. To request that document from the plugin, which is published in the anthropics/financial-services GitHub repository, a user types `/cim` followed by the company name, in the form `/cim [company]`:

```
/cim Target
```